**How to read the text of a project document through the compliance API**

A developer who calls the Claude API's Get project document metadata endpoint and looks for the document's text will not find it, because that response carries no content body. Retrieving the text takes a separate request to the sibling compliance endpoint. Drop `/metadata` from the end of the path and keep the same document ID:

```
GET /v1/compliance/apps/projects/documents/{document_id}
```